Ten chapters of a fantasy novel went out for translation in parallel, one agent run per chapter. The publisher's developer told each run to append invented place names to `glossary.txt`, expecting one combined list. He got ten short lists that disagreed with each other.

The runs were sessions in Claude Managed Agents (beta), all pointing at one environment, the reusable definition of the sandbox where an agent works. In the Python SDK each started like this:

```python
session = client.beta.sessions.create(
    agent=agent.id,
    environment_id=environment.id,
)
```

Reusing `environment.id` across many sessions is supported, but what they share is the configuration. Each session receives its own isolated sandbox instance, a fresh Linux container, and sessions do not share filesystem state. Every chapter therefore wrote to a separate `glossary.txt`, and a common glossary cannot depend on the sandbox's disk.